**Q: When does the Anthropic SDK actually run my Okta token function? I'm trying to decide whether to memoize it in a service that runs for days.**

A: Don't memoize it indefinitely. In Workload Identity Federation, your Okta JWT is exchanged for a short-lived Anthropic access token. Where the SDK's identity token option takes a provider (a callback that supplies the JWT), the SDK calls that provider each time the Anthropic access token approaches expiry.

A long-running service will therefore hit the provider repeatedly, and it should get a fresh Okta token on every call. In Python, that means the function passed as `identity_token_provider` to `WorkloadIdentityCredentials` should request a token from Okta's `/v1/token` endpoint when it runs and return the new `access_token`, not a value stored once and kept forever.